An auction house uses an assistant to write catalog entries. Its developer pastes each lot's details into the assistant's standing instructions, next to the rules about tone, and so has to re-save the whole thing for every clock and vase.

Claude Managed Agents (beta, header `managed-agents-2026-04-01`) separates these two kinds of text. The agent's `system` field holds a system prompt that defines behavior and persona. The work to be done goes in user messages. In the Python SDK, the saved part looks like this:

```python
agent = client.beta.agents.create(
    name="Catalog Writer",
    model="claude-opus-5-6",
    system="You write restrained, precise auction catalog entries.",
)
```

A request such as "Describe lot 42, a walnut mantel clock" is then sent as a user message in a session, and the agent stays as it is. The field's spelling depends on the SDK: Ruby uses `system_`, while C# and Go use `System`.